Every outbound connection at one agency passes through a proxy, and the network lead is reviewing the plan to roll out a terminal coding assistant next month. In his earlier lab tests, Claude Code got through that proxy only with the `proxyAuthHelper` setting in place.

He should pause the rollout and talk to the agency's Anthropic representative before deploying. With Claude for Government, where the Claude Code command-line tool is in early access, the organization's settings arrive through the gateway sign-in. After sign-in they turn off `proxyAuthHelper` wherever it is set, along with five other settings: `apiKeyHelper`, `awsAuthRefresh`, `awsCredentialExport`, `gcpAuthRefresh`, and `otelHeadersHelper`. Placing `proxyAuthHelper` in the device's managed settings rather than a user's own settings does not keep it active.

The question affects connectivity, because Claude Code must reach the gateway address over HTTPS on port 443.